**Does the tool loop run differently inside a batch?** Specifically the iteration cap for Claude API server tools.

The mechanics are the same and the cap is higher. With server tools such as web search, the API executes tool calls in a server-side agentic loop. A batch request runs that loop as a synchronous request does, with a higher per-turn iteration limit. A turn that reaches the limit ends with `stop_reason: "pause_turn"`.

To resume, submit a follow-up request containing the returned content. If the request enables Resumable Messages, which are in beta, continue the `pause_turn` result in a later batch and send its resumption token along with the paused content.